`...Union` structs are how the Anthropic Go SDK represents Claude Managed Agents parameters that can take more than one shape. Each variant has a field starting with `Of`, and setting that field picks it: `OfCloud` for a cloud environment, `OfLimited` for limited networking, `OfString` for an agent given by ID. Values are wrapped with helpers such as `anthropic.String(...)` and `anthropic.Bool(...)`.

```go
anthropic.BetaSessionNewParamsAgentUnion{
    OfString: anthropic.String(agent.ID),
}
```